**Why commands in the Small Business plugin fail at the joins**

Anthropic's Small Business plugin, kept in the anthropics/knowledge-work-plugins repository on GitHub, includes a shared guide at `small-business/shared/chain-seams.md`. It covers defects that appear only when a command runs several skills end to end. A seam is the join between two steps of such a chain, where one skill hands a value to the next.

According to the guide, the seam defects share one shape: a figure that is true in one skill's world is carried into another skill's world and read as true there too. The guide describes this as the same mistake as the one in `absent-is-not-zero.md`, one level up. In that file's case, a hole in the data was read as a fact about the business. At a seam, the error lies in assuming that a figure's truth travels with it.

The remedy is a question that Claude is told to ask before any handoff: what did this value measure, and does the receiving skill measure the same thing? A negative answer does not block the handoff. The value still crosses, but only as labelled context, and it is never used as an input to arithmetic.

Calendar work brings a further warning about accepting an answer unchecked. The scheduling tool `suggest_time` can report a day as available although a real conflict sits on it. Anything that relied on that report would propose, or book, a slot directly over an existing meeting, and the owner would discover the problem only after double-booking themselves.